Repetitive web forms, multi-step site workflows and website features that need testing can be handled by Claude acting inside the browser, with no need for a person to click through every step. This is the role of Claude in Chrome, an extension that shows Claude in a Google Chrome sidebar, where it sees the current work and performs actions. Reading and email fit it as well: it summarizes articles and papers during browsing and helps draft replies or manage an inbox.